**Q: With Claude Security, somebody on our team still has to kick off each scan by hand, right? I'm planning who should own that chore.**

Not in the beta version that Anthropic announced on October 21, 2026. According to Anthropic's changelog, Claude Security "no longer waits for someone to start a scan." Instead it follows your repositories as the code changes, so scanning continues without a person launching each run. It also stays with what it reports: once a scan produces a finding, Claude Security keeps tracking that finding until it is fixed. This continuous-scanning version was released in public beta for Claude Enterprise customers, and an admin enables it in the admin console.